**Worked example: researching someone outside the workspace with Common Room's contact-research skill**

Suppose a sales rep asks Claude, "Who is Dana Reyes at example.com?" and neither the person nor the company is in the rep's Common Room workspace. The contact-research skill, from the partner-built Common Room plugin in Anthropic's knowledge-work-plugins repository, covers this case.

The Contact query comes back empty, so the skill has Claude say, "Common Room doesn't have a record for this person." Because the rep gave both a name and a company, the lookup moves on to Prospector, the Common Room data used for people who are not in the workspace.

Claude searches `ProspectorContact`, filtering on `fullName` `like` Dana Reyes and `companyDomain` `eq` example.com, and asks for four fields: `title`, `companyName`, `seniority` and `linkedInHandle`. This is a read, and it adds nothing to the workspace. Had several people matched, Claude would show them and ask the rep to choose; had none matched, it would say so and offer a web search on the name and company.

Here one record matches. Since the company is also missing from Common Room, Claude looks it up in `ProspectorCompany` with `groupWebsite` `eq` example.com. The operator matters: the skill calls for an exact match because `like` returns unrelated companies. The requested fields are `description`, `employees`, `revenueRange`, `subIndustry`, `technologies` and `location`.

The research stops there. Prospector has no activity, no scores and no Spark (Common Room's research on background, influence signals and persona), so Steps 2–5 are skipped: fetching contact properties, reading Spark, assessing account context and identifying conversation angles. Claude instead produces the skill's "Not in Common Room" output.